Six settings configure the Node.js orchestrator example in the Zoom plugin for Claude. The OAuth token request uses `ZOOM_ACCOUNT_ID`, `ZOOM_CLIENT_ID` and `ZOOM_CLIENT_SECRET`. Meeting creation uses `ZOOM_HOST_USER_ID`, webhook signature checks and URL validation use `ZOOM_WEBHOOK_SECRET`, and the server listens on `PORT`, falling back to 3001:

```js
app.listen(process.env.PORT || 3001, () => {
  console.log('orchestrator listening');
});
```

All six appear under "Environment Variables" in the plugin's guide "Automatic Skill Chaining: REST API + Webhooks".